**What exactly is Supersql in the Claude marketplace?**

Supersql is a plugin listed in the Claude marketplace at claude.com/marketplace/plugins/supersql. Its listing describes it as a SQL client and database client for Postgres and SQLite files on a Mac. The plugin bundles a Supersql connector, which connects to mcp.supersql.app, along with a set of skills whose names begin with `supersql-`, such as `supersql-app`, `supersql-agents` and `supersql-data-files`. Reaching a person's own databases also takes the Supersql app on their Mac, according to the listing.